"System prompt" and "system card" sound alike, but for Claude Fable 5 they name two separate documents. The system prompt is what Claude Fable 5 uses on claude.ai and in the Claude apps, and it is published in the Claude Platform release notes at https://platform.claude.com/docs/en/release-notes/system-prompts/overview#claude-fable-5. The system card is a report of safety evaluations and deployment decisions, covering both Claude Fable 5 and Claude Mythos 5, and it lives at https://www.anthropic.com/claude-fable-5-mythos-5-system-card.